The Bundle target is the object that the beta Claude Tag API (Claude Enterprise only) returns after a Bundle, a named set of access for Claude, is attached in Slack. Its `id` starts with `btgt_`. A channel attachment also reports `type` as "slack_channel", `slack_channel_id`, and `created_at`. A later detach needs this target ID together with the Bundle's own ID.

```json
{
  "type": "slack_channel",
  "id": "btgt_011CZkZpBv9yQd6wKhAr8MnU1CZkZwPd5fSj8tMxUr3ZcH",
  "slack_channel_id": "slch_011CZkZmRt4vNq8sHbYw2KdX",
  "created_at": "2026-10-19T16:21:44Z"
}
```